Priya maintains an internal billing service, and every Monday she spends a morning rereading files that changed since the last review, hunting for problems nobody flagged. She wants that sweep to happen without her and to produce something her dashboard script can parse.

The Claude Cookbook recipe "Build a scheduled repository reviewer," published August 26, 2026, is built for this job. It uses the Claude Agent SDK in Python to create an agent that runs unattended, only reads the repository, and reviews it on whatever schedule Priya picks. Each run returns a verdict and a list of findings validated against a JSON schema, so her script reads fields instead of scraping prose. The notebook walks through the first two review cycles by hand and finishes by putting the same reviewer on a schedule that she runs herself.